# Memo to the on-call team: unattended sessions on self-hosted Claude Managed Agents 0.20.0

Our nightly jobs create sessions that nobody watches. After we move self-hosted Claude Managed Agents from 0.18.0 to 0.20.0, four behaviors affect those jobs.

First, don't count on a reply cap. When a turn calls sandbox or custom tools, 0.20.0 doesn't halt it at 500 model replies, and the turn can continue without a limit. Every unattended session must get a session budget. The amount is expressed in cents, so a value of "500" is $5.

Second, an agent may launch a workflow run on its own. Any agent with the `multiagent` type `multiagent_20261001` can start a run without being asked, and a single run can start up to 1,000 agents. When we leave workflows on, we need to limit what a run spends.

Third, workflows change our rollback options. Dynamic workflows are enabled by default in 0.20.0. After the first run, the only rollback is a backup restore, which discards whatever was written after the backup. Until we're sure that we're keeping 0.20.0, the server setting `workflows.enabled` is `false`. We deploy with Docker Compose, so it goes in the new release's `compose.config.yaml`:

```yaml
workflows:
  enabled: false
```

A Kubernetes deployment would place the same setting under `server.config` in the server values file.

Fourth, a job runner can be left waiting even when nothing is wrong. Our runner answers tool calls, and it sometimes repeats an answer. If it approves, denies or sends a result for a call that has already closed, an idle event might not follow. The runner must not wait for `session.status_idle` in that case.